**Setup is forbidden: restriction, account team or token?**

Tenant Restrictions, the IP allowlist or another organization restriction can refuse MCP tunnel setup in Claude Enterprise, and replacing the token changes nothing then. Review every restriction in use, and handle those two with the `HTTP 403 Forbidden` fixes. That advice covers any 403 message apart from two named ones. Storing some other API key, or having a plan or compliance configuration that excludes tunnels, gives `Permission denied`, which calls for a new setup token. Your Anthropic account team handles `Tunnel management API is not enabled`.